Localhost-only clients call for extra caution in MCP (Model Context Protocol) authorization, since an attacker can bind the same local port and intercept the authorization code while posing as the real client. Moving from Dynamic Client Registration (DCR) to URL-based client identifiers does not change this exposure: with localhost redirects, the two carry identical risks. Servers SHOULD therefore show additional warnings for such clients. That recommendation belongs to SEP-991 on Client ID Metadata Documents, created 2025-07-07 and since finalized as a historical record, which leaves complete mitigation out of its scope.